**Q: One request in my Claude Message Batch has `"bill_to": "user_profile"` in its `billing_policy`. Does that sink the whole batch? Who pays?**

The batch carries on, and nobody pays for that request. `billing_policy` declares which organization is billed, and `"bill_to": "user_profile"` asks to bill the customer behind a user profile, which Message Batches does not currently support. On the beta `POST /v1/messages/batches` endpoint, a request that sets that value gets an `errored` result with an `invalid_request_error`. Nobody is billed for it, and the batch's other requests run as usual.

To avoid the error, omit `billing_policy` from the request's `params` or send the default:

```json
{"type": "billing_policy", "bill_to": "self"}
```